**`./workshop check`**

The `./workshop check` script in `anthropics/agent-sdk-workshop`, the workshop for the Python Claude Agent SDK, catches setup problems before the timed exercises begin.

```bash
./workshop check
```

Among the issues it is meant to find are a wrong Python version, a missing key, and edits made to `.env.example` when they should have gone into `.env`.